Dev's data team writes everything in Python and keeps its infrastructure in CloudFormation templates. A colleague suggests an assistant for their AWS functions, and Dev worries that it will hand back code in a language nobody on the team maintains.

The AWS Serverless plugin in the Claude plugin marketplace does have defaults: TypeScript for code and CDK for infrastructure. Those are not the only options. The plugin also supports Python and JavaScript as languages, and CloudFormation and SAM for infrastructure, and the way to get them is simply to ask. If Dev states no preference, he should expect TypeScript and CDK. If he says in his request that he wants Python with CloudFormation, both are within what AWS Serverless supports, so his team can keep its current stack.